A skeptical engineering lead, Bettina, asks whether any company has its entire engineering staff working with an AI coding tool, and whether the generated code gets kept or thrown away.

Fifth Dimension is one example. According to Anthropic's October 27, 2026 article on managing costs and demonstrating ROI for Claude Code on Google Cloud, Fifth Dimension's engineers universally used Claude Code on Google Cloud. Combined, they were writing over 300,000 lines of code a month with a 98% acceptance rate. The line count is a total across all of the company's engineers, not a per-person figure. Bettina can check comparable numbers for her own team, since Claude Code's OpenTelemetry metrics let organizations track or derive lines of code modified and code suggestion accept rate.